# Troubleshooting: PHP Message Batch requests have no `custom_id`

**Applies to:** Message Batches in the Claude API PHP SDK, where several message requests are submitted together and each one carries an identifier chosen by the caller.

**Symptom:** Every entry in the batch appears to have an identifier in the PHP code, yet the request that is sent contains no `custom_id`.

**Cause:** The array key is spelled `customId`, with a lowercase final `d`:

```php
// Wrong spelling
['customId' => 'req-1', 'params' => [...]]
```

The SDK passes `customId` along exactly as typed. The outgoing request therefore holds a key called `customId` and lacks `custom_id`.

**Fix:** Two spellings work when you build a request entry. Pick either one:

```php
['customID' => 'req-1', 'params' => [...]]
['custom_id' => 'req-1', 'params' => [...]]
```

**Why the identifier matters:** Batch results can come back in any order, so the position of a result says nothing about which request produced it. The identifier is what you match on. On a result entry, the property is named `customID`, whichever of the two valid spellings you chose on the request side:

```php
foreach ($client->messages->batches->resultsStream($batch->id) as $entry) {
    $id = $entry->customID;
}
```

**Quick check:** Run a case-sensitive search of the batch-building code for `customId`. Replace each hit used as a request key with `customID` or `custom_id`.